You hold an ID beginning with `tkey_`, taken from a `claude_chat_tags_updated` activity in the Compliance API's Activity Feed, and want to know which tag key on the Claude Enterprise chat it stands for. The activity won't say, as it never includes key text. Get the tag key by that ID instead, authenticating with an Enterprise Admin API key that has been granted the `read:project_tags` scope.